**Q: The plugin has `defaultEnabled: false`, so I expected it to stay off. Why did it load in the cloud Cowork session I launched from a claude.ai chat?**

That value isn't honored there. In a cloud Cowork session started from a claude.ai chat, Claude Code ignores `defaultEnabled: false` when it loads a synced plugin, meaning a plugin that's turned on for your claude.ai account and loads as `<name>@synced`. To keep it off in those sessions, turn the plugin off for your account on claude.ai. That option isn't available when your organization requires the plugin. If you make the change during a running cloud Cowork session and nothing differs after a few messages, start a new session.